**plan-payroll: Claude stages, the owner submits**

The plan-payroll skill in Anthropic's Small Business plugin forbids Claude from submitting payroll. Its wording is "The chain stages; the owner submits," and the rule holds even if the owner tells Claude to go ahead. A similar limit covers the reminders that the chain drafts for overdue invoices in order to close a cash gap: they remain drafts, and none is sent until the owner has approved it.